Finding out what is overdue on a sprint board, with a breakdown by status and any blockers flagged, can be requested as an ordinary sentence in Claude Cowork. A summary of the week's activity on a board such as the Product board, with stuck work flagged, can be requested the same way. Both are example prompts that the marketplace listing suggests for the monday.com plugin for Claude Cowork, which is used by asking in plain language.